Dev is a freelance photographer with no programming background. He wants to give his assistant in Claude an email address, but he is wary of copying long secret keys between websites and worried about paying just to register. The AgentMail connector in the Claude marketplace, which gives AI agents their own inboxes, avoids the key step. It connects via OAuth using his AgentMail console identity, meaning his account in the AgentMail console, so no API key is required in Claude. AgentMail's listing says connecting takes seconds. Signing up is free at console.agentmail.to. Dev registers there, chooses "Add to Claude" on the AgentMail listing, and connects with that console identity.